**Hit Ctrl+D by accident and got dumped back to my shell. Is the conversation gone?**

*I was attached to a Managed Agents session with `ant beta:sessions connect` and hadn't typed anything yet.*

Nothing was lost. On an empty input line, Ctrl+D does the same thing as Ctrl+C in this view: it detaches your terminal. Detaching disconnects only you, and the session carries on running. Attach again with the same ID:

```sh
ant beta:sessions connect sesn_011CZkZAtmR3yMPDzynEDxu7
```

The `ant` CLI reloads the full history on reconnect, including whatever happened while you were away. When you do want the agent to stop what it is doing, press Esc, which sends a `user.interrupt` event.